An elevator maintenance firm summarizes technician reports with Claude. For report 212, the timing file holds two durations, yet the code asked for one summary and received one. The developer suspects a duplicate job in the queue.

The timing code is registered as Anthropic SDK middleware, a hook that wraps requests and responses, and its position explains the extra entry. Middleware sits between the SDK and the HTTP client, inside the loop in which the SDK retries. The whole chain runs on each attempt to send, and every automatic retry counts as an attempt. A call that is retried once is therefore timed twice, and a logging middleware would likewise log it twice.

Read each entry as one attempt. The application gets its result only after the last attempt, so a measurement taken around the API call in the firm's own code covers the call as a whole.